A request to respond, a warning, and a question are three kinds of message that Anthropic can send an organization through the beta Safety Cases API (Compliance API). The subject can be the whole organization, or specific Safety Cases whose IDs appear in `case_ids`. Each such message is a Safety Notice, and `kind.type` labels it `response_requested`, `warning` or `question` respectively. The set is open-ended. Write code that keeps working when a fourth kind appears, because Anthropic can introduce new ones.